`maxTokens`, `messages`, `model` and `tools` are the named arguments passed to `toolRunner` in the Claude API's PHP SDK, where the tool runner is a beta helper that executes Claude's tool calls. The model can be a constant from `Anthropic\Messages\Model`. Each yielded message has blocks in `$message->content`, where `Anthropic\Beta\Messages\BetaTextBlock` holds text and `BetaToolUseBlock` gives the name of the called tool. `$calculateSum` below is a `BetaRunnableTool`.

```php
$runner = $client->beta->messages->toolRunner(
    maxTokens: 1024,
    messages: [['role' => 'user', 'content' => "What's 15 + 27?"]],
    model: Model::CLAUDE_OPUS_5_6,
    tools: [$calculateSum],
);
```